One request passes and the next is refused, although both carry a key owned by the organization that runs the session. The passing request reads a session; the refused one deletes a memory store. Nothing is wrong with the key: memory store deletion fails no matter which Claude organization owns it, whereas a session read is left alone for the session organization's keys. This split results from the Claude API restrictions that apply to code in Claude Managed Agents (beta) cloud sandboxes with `limited` networking.